**I only do equity research. Can I skip straight to that plugin in Claude's Financial Services marketplace?**

Add the financial analysis plugin first, even if research is all you do. It is the core plugin in Anthropic's open-source financial services set for Claude, and the add-ons, equity research included, build on it. It supplies the shared tools they use and holds all the shared MCP connectors, which are the links to third-party financial data providers.

The core plugin also does modeling work of its own. With it, Claude builds comparable company analyses, DCF (discounted cash flow) models, LBO (leveraged buyout) models, and 3-statement financials. So the order is financial analysis, then equity research or whichever other add-ons your workflow needs. Have its output reviewed by a qualified professional before you decide anything on it.